A financial analyst keeps her formatting preferences in a personal instructions file in her home directory. She reports that Claude ignores them in Cowork and Chat in Claude Desktop. Her administrator had saved effort by listing everyone's whole home folder as an allowed place to work.

That list is `allowedWorkspaceFolders`, and its behavior changed in Claude Desktop v18.19841.1 (2026-12-01). Where the list holds the home folder, or a folder above it, Cowork and Chat do not load `~/.claude/CLAUDE.md` or `~/.claude/rules`. The administrator should look for such an entry, since it is what triggers the skip.

The same release carried advice for SSH hosts. If a listed folder on the host is a symbolic link and stops working, the administrator should check where the link leads and list the project folders at that location.